**Architecture decision record: keeping `allowed_hosts` short for a documentation agent**

*Context.* Our Claude Managed Agents agent reads vendor documentation with `web_search` and `web_fetch`, in an environment that uses `limited` networking. In that mode the environment's `allowed_hosts` list applies to both tools. `web_fetch` returns an error result for a host the list does not match, `web_search` omits results from such hosts, and a list with no hosts leaves both tools with nothing to return.

*Option A: add every site that might be useful to `allowed_hosts`.* The web tools would reach them, but each host added for the tools' sake is opened to the sandbox as well.

*Option B: switch to `unrestricted` networking.* The environment would then place no limit on the web tools, since `allowed_hosts` restricts them only under `limited`. Per-tool domain lists would still apply, because they work whatever the environment.

*Option C: stay on `limited`, list few hosts, and add per-tool lists.*

*Decision.* We chose Option C. A host enters `allowed_hosts` only when we accept that the sandbox can reach it too. On the `configs` entries of `agent_toolset_20260401`, each tool gets `allowed_domains`, which makes the listed hosts the only reachable ones. We did not choose `blocked_domains`, which names hosts that are never reached, because we know our sites in advance. The two fields are mutually exclusive on a single entry, although each tool has its own list and could use a different type.

*Consequences.* A new site has to be added in both places, the tool's list and `allowed_hosts`. The per-tool lists continue to hold if the agent later runs in an `unrestricted` environment.